A molecular biologist working out one narrow mechanism inside a process shared by all cells fears that a single mechanism will look too small to matter. The Optimization Function Selection skill in Anthropic's bio-research plugin addresses this with its basic science example, ribosome stalling. Basic science is judged on two axes: generality, or how fundamental the object of study is, and learning, or how much was learned. The skill scores ribosome stalling HIGH on generality because translation is universal, and MEDIUM on learning because it is the mechanism of one quality control system. Its assessment is that high generality alone yields substantial impact, since a high score on either axis is enough. The framing it suggests is "Updates our understanding of translation quality control." The biologist can likewise lead with how widely her process applies.